**One workflow, one beta header**

Building a specialist agent on Claude Managed Agents can involve two steps with different header needs. In the first, you manage a custom skill's definition through the Skills API, a separate API that is out of beta and requires no beta header. In the second, you create the agent and list the skill in its `skills` array, for example as `{"type": "custom", "skill_id": "skill_abc123"}`. This second step is the one with a beta header, and its value is `managed-agents-2026-04-01`.